Gabriel looks after a bookkeeping agent for an accounting practice and wants to add a folder of skills for year-end work. His draft request lists only the new folder, on the assumption that it will be appended to the ones already attached.

It would replace them. On the beta Update Agent endpoint of Claude Managed Agents on Amazon Bedrock (`POST /anthropic/v1/agents/{agent_id}`), `skills` lists folders of skills and is a full replacement, so Gabriel must send the existing folders together with the new one. The maximum is 20. In a response, a folder looks like this:

```json
"skills": [
  {
    "path": "/workspace/skills",
    "type": "sandbox_path"
  }
]
```

Omitting `skills` keeps the current folders. Sending an empty array or null clears them all.